**Worked Example: A Portfolio Built with the Folder Plugin**

This example follows an illustrator who has added Folder, a plugin from the Claude Marketplace on claude.com. The plugin's listing presents it as a way to find, read, save and edit the files in a person's Folder folders. It includes skills, each of which covers one kind of request, and three of them match the steps below.

**Step 1: Gathering files.** The illustrator asks Claude to bring one file in from a link and another from the computer, then to edit a saved file. All of this falls under folder-files, the skill meant for questions about a person's files and for requests to save one. When the edit turns out to be unwanted, the same skill covers looking at the file's history and putting a version back.

**Step 2: Publishing a page Claude wrote.** Claude drafts an introduction page, and the illustrator asks to publish it. Requests to publish, keep or share a page that Claude made are what folder-artifacts is for. The skill covers publishing the page to Folder as an artifact and sharing it. After people leave notes on the page, it also covers reading those notes and changing the page with a new version.

**Step 3: Going online.** Finally, the illustrator asks to put the portfolio folder on the web. The folder-websites skill is meant for a site, a portfolio or a folder of pages. The address can be a free name on folder.dev or a domain that the illustrator owns. A later request to take the site down is covered by folder-websites as well.